**Checking that Claude can use your server**

To find out whether an MCP (Model Context Protocol) server works with Claude, a developer doesn't point it at a staging environment. The check is made with the actual Claude client. In practice that means entering the server's URL so it becomes a custom connector, running its auth flows through the MCP Inspector, using a tunnel if the server is local, and getting a test account ready for Verified review. Together these steps make up connector testing for Claude.